**One extra field for buyers of API access**

If what an end customer buys from a platform is API access, their user profile needs one addition at creation time during Enterprise Frontier Safeguards (EFS, beta) onboarding on Claude Models on Google Cloud (Google managed). The value is `passthrough`, and the name of the field that takes it depends on the SDK: a Go or C# developer sets `AccessType`, a PHP or Java developer sets `accessType`, and elsewhere it is `access_type`.